Claude Opus 4.8 was described by Anthropic as its most capable model on launch day, May 28, 2026. Requests select it with the ID `claude-opus-4-8`. On the output side, the model's maximum was 128k tokens. On the input side, it supported high-resolution images of up to 2,576 pixels on the long edge, a limit unchanged from Claude Opus 4.7.

```json
{ "model": "claude-opus-4-8" }
```